**Q: Terminated event: keep reading or leave?**

*I've learned that some Claude Managed Agents events look final but aren't, like errors and certain idle states. Is the terminated status another one where my Go loop should carry on?*

This one is an exit. When the stream delivers `anthropic.BetaManagedAgentsSessionStatusTerminatedEvent`, leave the event loop. Unlike the idle event, it comes with no condition to test first. In the Anthropic Go SDK:

```go
events:
for stream.Next() {
    switch stream.Current().AsAny().(type) {
    case anthropic.BetaManagedAgentsSessionStatusTerminatedEvent:
        break events
    }
}
if err := stream.Err(); err != nil {
    panic(err)
}
```

The `stream` value is the one returned by `client.Beta.Sessions.Events.StreamEvents`. You're right about the other two: keep streaming after a session error event, and after an idle event whose stop reason is `requires_action`.